The Anthropic SDK for Rust checks a reply when it is read, since a plain field can't say that nothing came. For the generated types, this check takes the place of the rule shared by client libraries against rejecting a response. Helpers, the hand-written public code built on the generated client, add no checks of their own, and a long-running helper reads leniently. A field that the spec makes required on a released type goes in `kept_optional`.